An associate at a small asset manager hears about an unfamiliar listed company in a morning meeting. All she has is its stock symbol, with no filings or spreadsheets yet, and she wants to understand what it does and who runs it. That is enough to start Task 1 (Company Research) of the initiating-coverage skill in Anthropic's financial-services repository.

Task 1 researches a company's business, management, competitive position, industry and risks. It is fully independent of the skill's other four tasks and needs only a company name or ticker symbol. The skill tells Claude to verify that the name or ticker was provided, load detailed instructions from `references/task1-company-research.md`, carry out the qualitative research workflow and deliver the research document. For Tesla, the request would read:

```
"Use initiating-coverage skill, Task 1 for Tesla"
```